Small businesses that want simpler sales and customer management are the audience named by one connector in the Claude marketplace. That connector is Bigin by Zoho CRM, whose listing carries an "Add to Claude" option. The stated aim of simplifying sales and customer management for small businesses is how the marketplace listing itself describes the connector.